**I've never touched Zoom's REST API. Does the Zoom plugin for Claude suggest an order for learning it?**

Yes. The partner-built Zoom plugin in Anthropic's knowledge-work-plugins repository includes a reference skill for the Zoom REST API called `build-zoom-rest-api-app`, and its Quick Start Path gives newcomers seven steps:

1. Run preflight checks with `RUNBOOK.md`.
2. Understand the API design (`concepts/api-architecture.md`).
3. Set up authentication (`concepts/authentication-flows.md`).
4. Create your first meeting (`examples/meeting-lifecycle.md`).
5. Handle rate limits (`concepts/rate-limiting-strategy.md`).
6. Set up webhooks (`examples/webhook-server.md`).
7. Troubleshoot issues (`troubleshooting/common-issues.md`).

The preflight runbook comes before everything else. The final troubleshooting file deals with token refresh, pagination pitfalls and common gotchas.